**Q: How does the claude-for-legal tabular-review skill keep quoted text from running as a formula, and does it do that to every single cell?**

Its Excel Output Spec, part of Anthropic's corporate-legal plugin, tells Claude to prefix the cell text with a single quote:

```
'=SUM(A1:A10)
```

Written that way, the cell displays `=SUM(A1:A10)` as text and nothing is executed. The rule applies to every cell containing text sourced from a document, a tool result or a user paste. Two kinds of content are considered safe: column headers that Claude controls and computed values that Claude produces.